Priya, an engineering lead, is planning next quarter's work. Her team runs a fork of the email agent demo from anthropics/claude-agent-sdk-demos and wants live dashboards in its chat. She found a design for this and needs to know how much of it she can count on.

The design is the UI State and Components Specification, a TypeScript plan for keeping persistent data (UI state) separate from the React components that display it. It is an undated proposal, and no item on its implementation checklist is checked, so Priya should read it as a plan and not as a record of finished work. The checklist has five phases:

1. Core Infrastructure
2. Component System
3. WebSocket Integration
4. Frontend
5. Examples, covering a financial dashboard, a package tracker and a task board, plus documentation and tutorials